**What makes a Claude application reliable**

A developer who wants a dependable application built on Claude has two questions to answer: how to write a better prompt, and how to tell whether that prompt does its job. Techniques for the first question come from prompt engineering. Measurements for the second come from prompt evaluation. Reliability calls for understanding both, since writing a good prompt does not by itself show how well it performs.